**Q: So Claude reads the test output and decides whether a module is PROVEN, right?**

No. In the `modernize-verify` command of the code-modernization plugin for Claude Code, a script computes the verdict. It applies fixed rules, and those rules are written into the output. The script counts tests only from files that it parses itself. For that reason the command tells Claude to keep the result file or the raw log of every test run and every canary run, and never to type a count into `test-runs.json`. A canary run is a test run on a scratch copy of a module in which one important line was deliberately broken.